**Q: I'm building a cost model for an extraction pipeline. Should responses that fail Claude's schema enforcement count as spend?**

Count them. When a Claude API structured outputs response ends with `stop_reason: "schema_enforcement_failed"`, which models later than Claude 5.5 can return when output doesn't match the schema, you're billed for that response. The charge doesn't depend on getting something usable. The `content` array can be empty, the JSON can be absent, or the JSON can stop partway through. In every one of those cases the right move is to discard the response. These mismatches are rare. On Amazon Bedrock the failure looks different, arriving as a 400 error or a stream that ends with an error.